**Best practices for summarization RAG**

The Claude Cookbook's best practices for summarization RAG, meaning retrieval-augmented generation that ranks documents by their summaries, cover three areas:

- **Optimal summary length:** try different lengths to find the balance between being concise and being informative.
- **Iterative reranking:** consider several rounds of reranking for more precise results, especially with larger document sets.
- **Caching:** store summaries and initial rankings so that repeated queries perform better.

They accompany the Summary Indexed Documents approach in the guide "Summarization with Claude".